Building one flat list of PDF references from a Claude API answer means walking through every block in `response.content`, and some of those blocks are plain connecting text with nothing cited. Python SDK code therefore confirms that a block has a non-empty set of citations before iterating over them, then filters by type, since PDFs are cited as `page_location`. For a response from `claude-sonnet-5-5` or another current Claude model with the citations feature enabled, the test that skips uncited blocks is a `hasattr` check combined with a truthiness check.

```python
pdf_citations = []
for content in response.content:
    if hasattr(content, "citations") and content.citations:
        for citation in content.citations:
            if citation.type == "page_location":
                pdf_citations.append(citation)
```